A developer's contract-drafting agent passes long blocks of text as arguments to a save tool. Old tool output is being removed from the conversation as intended, but those lengthy arguments are still there, occupying context.

That is the default behavior of tool result clearing (`clear_tool_uses_20250919`), one of the server-side strategies in the Claude API's context editing beta (header `context-management-2025-06-27`). The `clear_tool_inputs` option controls whether a tool call's parameters are cleared together with its result. It defaults to `false`: only results go, and Claude's original tool calls remain visible.

Because the bulk here sits in the calls themselves, she enables the option in the Python value passed as `context_management`:

```python
context_management = {
    "edits": [
        {
            "type": "clear_tool_uses_20250919",
            "clear_tool_inputs": True,
        }
    ]
}
```

With it on, cleared interactions lose their parameters as well as their results. An agent that needs its earlier calls to stay visible should leave the default in place.